Context editing treats staleness, compaction treats length, and memory treats persistence in long-running agents on the Claude API. Context editing clears old tool results and completed thinking that have piled up over many turns. Compaction summarizes earlier context on the server when a conversation is likely to reach or exceed the context window limit. Memory has Claude read and write files so that state lasts beyond one conversation. The first two operate within a session, while memory works across sessions. Many long-running agents use all three.